For isolation on a Kubernetes cluster, the components that connect Claude to private MCP servers are best given a namespace of their own. The Anthropic token for the Tunnels API goes into an environment variable first, and the install command reads it from there. Both practices appear in the Helm install of MCP Tunnels, a private beta feature:

```shell
read -rs API_TOKEN && export API_TOKEN

helm install mcp-tunnel \
oci://us-docker.pkg.dev/anthropic-public-registry/charts/mcp-tunnel \
--version 0.1.0 \
--namespace mcp-tunnel --create-namespace \
-f values.yaml \
--set api.token="$API_TOKEN"
```

Helm's release history Secrets retain the token, and Kubernetes Secrets are not encrypted at rest by default, so revocation should follow the install.